**Logs now, shutdown after the archive, on Compose**

Preserving logs and then halting the stack are the engineer's first tasks when a Claude Enterprise MCP tunnel on Docker Compose is compromised. Change into the install's deployment directory, because that's where the commands run. Write timestamped logs to a file right away:

```bash
(umask 077; docker compose logs --timestamps > ~/tunnel-logs.txt)
```

Halting the stack must wait until an Owner has archived the tunnel, and it will cut any calls that are open. The command for it is `docker compose down -t 0`.